**Letter to a developer building a first chat feature on the Claude Messages API**

Dear Ines,

You asked where Claude keeps the conversation between requests. By default it isn't kept anywhere. The Messages API is stateless, so a request knows nothing about the ones before it, and the `messages` list has to carry the whole history each time.

Each new turn adds two entries to that list. The first is an `assistant` message that holds the `content` array from the last response, unchanged. The second is the new `user` message. After a greeting, the list looks like this:

```json
[
  {"role": "user", "content": "Hello, Claude"},
  {"role": "assistant", "content": [{"type": "text", "text": "Hello!"}]},
  {"role": "user", "content": "Can you describe LLMs to me?"}
]
```

Please don't tidy that array. Once your feature uses tools, it can contain `thinking` and `tool_use` blocks, and those must go back exactly as they arrived.

You also mentioned message threads. That feature is in beta. With it, the API holds the conversation, and every later request carries only the new messages. A thread is best-effort and short-lived, though. Assume that it expires 5 minutes after the last response the API stored, and know that the API deletes every thread no more than 1 hour after its last use.

So keep your own transcript even if you adopt threads. When a request comes back as a 404 error with `error.details.error_code` equal to `thread_not_found`, you recover by sending the full conversation again and starting a new thread, and your copy is what you send.

Regards,
Marek